# Worked Example: Which PIN Should a Zoom Cobrowse Agent Receive?

Suppose a developer is building a support page with Zoom Cobrowse and finds two candidate PINs. One sits in the backend, and the other arrives from the SDK in the customer's browser.

The backend value comes from the customer session record. In the usual pattern described by the Zoom plugin's Cobrowse guide "Two Roles Pattern" (in Anthropic's knowledge-work-plugins repository), that server-side record stores a `session_id`, a generated PIN, a status of `active` or `revoked`, and an expiry timestamp. Displaying the stored PIN right away might look like the simplest option.

The guide points to the other value. In practice, it says, the PIN to hand to agents is the one that the customer SDK emits through this event:

```
session.on("pincode_updated", ...)
```

It also warns against relying on placeholder or provisional PIN values from pre-start backend records in user-facing flows. The developer therefore takes the PIN from `pincode_updated` and keeps any pre-start value out of what users see.

Presentation is the remaining decision. The guide says to always show one clearly labeled PIN in the UI, and it offers "Support PIN" as an example of a label. The developer puts the emitted value on the customer's page under that label and shows no second PIN beside it. Any link built for the agent carries that same value, so the PIN on the customer's screen and the PIN in the agent link match.